**Does Anthropic scan every plugin I add to Claude?**

*My understanding is that anything Claude lets me install has passed a security check. Someone sent me a plugin zip and I was about to upload it on that basis.*

That understanding is mistaken. Anthropic checks the Claude plugins listed in its directory, and for those, every version goes through automated validation and a security scan. The checks stop there. They don't extend to a plugin you add from a marketplace URL or to one you upload yourself, which includes the zip you were sent.

Since parts of a plugin can run code, add marketplace plugins and uploaded plugins only when they come from a source you trust.